The Parameter Fixation Strategy skill in Anthropic's bio-research plugin starts Phase 1, the parameter inventory, by asking the scientist for four things: the current project description, a list of what they think is fixed versus floating, their lab's core expertise, and what aspect excites them most. Fixed parameters are project choices that must stay, and floating ones could change.